**`thinking` in a Message Batch request**

`thinking` is an optional parameter inside the `params` object of each request sent to the Claude Message Batches API (`POST /v1/messages/batches`). It configures Claude's thinking. The value `{"type": "adaptive"}` leaves it to Claude to decide when to think and how much. The value `{"type": "enabled"}` turns on manual extended thinking, and it requires a `budget_tokens` of at least 1,024. Support varies by model: the `type` values that are accepted, and the behavior when `thinking` is left out, depend on the model that the request names.

```json
{"type": "adaptive"}
```